Contract, legitimate interest, consent, legal obligation, vital interests, public task, or other: a Privacy Impact Assessment should assign one of these bases to every processing purpose where the regime, such as GDPR or UK GDPR, demands an identified lawful basis. Naming the basis is not the end of the work, as Claude is also instructed to look into its requirements and any expectations around balancing tests or consent standards, citing controlling authority. This check comes from pia-generation, a skill in the privacy-legal plugin of Anthropic's claude-for-legal repository.